A build engineer named Sipho is editing a workflow in the claude-code-action repository and has a question. If Claude attempts something that needs approval and isn't on the step's list of allowed tools, what decides whether it goes ahead? He is also considering an older model for the job.

The repository's CLAUDE.md covers both under auto permission mode, which a step turns on by passing `--permission-mode auto` in `claude_args`. In that mode, a tool call that needs permission and that the allowed tools do not cover runs only if Claude Code's safety review passes it. The file still says to allow only the tools the job needs and to keep any `--disallowedTools` list a step has.

The model choice matters. CLAUDE.md says to use `claude-opus-4-6` or a newer model, because on an older one Claude Code falls back to its default permission mode.